**Q: How do the Claude API's context-shrinking features behave with my thinking setting? I got a 400 from one of them after disabling thinking.**

Check whether your request uses thinking block clearing, which is configured in the `context_management` field. It returns a 400 error when thinking is off, so remove it from requests that don't think, or turn thinking on.

Compaction interacts with thinking differently. It makes a summary call, and you can use it through the `compaction` field (compaction on demand) or a `compact_20260112` edit (compaction at a token threshold). In both forms, the summary call uses the `thinking` setting of your request, and it works within `max_tokens`. If the request has adaptive thinking, for example, the summary call uses adaptive thinking too.